**Q: If Claude in session A sends `/compact` to session B, does B compact its conversation? I was hoping to control my Claude Code sessions remotely that way.**

No. A command inside a Claude Code cross-session message, such as `/compact`, arrives as plain text, and Claude Code never executes it. Session B's Claude reads the characters like any other words in the message.

The receiving Claude can still act on what a message says, but the usual limits hold: Claude Code checks its tool calls against the receiving session's permission mode and rules. In your example, session B's permissions govern whatever Claude does there in response to session A's message.